An admin might want the sales group's access to a plugin handled separately from everyone else's in a Claude Enterprise organization. For organization-owned plugins, the Plugins API expresses this as an installation setting, which applies to one group or to the entire organization. The admin writes it with `POST /v1/organizations/plugins/{plugin_id}/installation_settings/{target}`, takes it away with `DELETE` on the identical `{target}` path, and checks what is in place with `GET /v1/organizations/plugins/{plugin_id}/installation_settings`.